An almond orchard's irrigation planner reasons over many turns on Claude Fable 5.2, and occasionally a turn gets retried on a backup model. Since the backup is an officially allowed one, the developer expects it to pick up the full chain of thought.

Being a permitted fallback target of Claude Fable 5.2 doesn't confer that. The Claude API drops the reasoning of Claude Fable 5.2 and Claude Mythos 5.2 for turns that run on any other model, with Claude Opus 5.6 as the only exception. Retries on permitted fallback targets count among those turns.

The planner should go on sending the entire conversation. The API removes the thinking blocks that the serving model can't read, bills nothing for them, and completes the request. Sending the `thinking-binding-controls-2026-08-01` beta header lists each dropped block in `input_transformations`.